**Q: Claude Code just forked my conversation and I never enabled anything. I thought that was opt-in?**

In current versions it's on by default. The behavior comes from fork mode, which lets Claude start a fork on its own. A fork is a subagent that inherits the entire conversation so far.

Two version numbers matter. In an interactive terminal session, fork mode is on by default from Claude Code v2.1.232. More generally, it is on by default from Claude Code v2.1.302.

If you don't want Claude starting forks, you have two options: add `"Agent(fork)"` to `permissions.deny` in your settings to stop forks only, or set `CLAUDE_CODE_FORK_SUBAGENT` to `0` to turn fork mode off.